Scheduling a midnight outage was the first plan at a ferry operator whose timetable agent calls an internal server. The team wants to replace its certificate authority's key pair and assumes the old certificate must be removed before a new one can go in.

No outage is needed. The agent uses an MCP tunnel (research preview on Claude Platform), and a tunnel holds up to two active CA certificates precisely so they can be rotated without downtime. Someone with the admin role works through four steps:

1. Register the new certificate alongside the old one in the **Certificates** section of the tunnel's detail page in the Claude Console.
2. Redeploy the proxy with the new key pair.
3. Confirm that traffic is flowing.
4. Click **Revoke** on the old certificate's row.

The old entry does not vanish afterward; it remains in the list with a **Revoked** badge.